**`protected override async`: the shape of a computer tool in TypeScript**

`protected override async` begins every tool definition in a subclass of `BetaAbstractComputerToolset20260801`, the beta computer use class in Anthropic's TypeScript SDK. Each method receives `ctx`, a `BetaToolsetCallContext`, and `input`. `screenshot` resolves to a `BetaScreenshotResult` holding base64 PNG data and a `mediaType`, `cursor_position` resolves to `{ x, y }`, and actions like `left_click` and `key` are typed `Promise<void>`. When `left_click` returns nothing, Claude reads "Clicked."

```typescript
protected override async screenshot(
  ctx: BetaToolsetCallContext,
  input: BetaComputerScreenshotInput
): Promise<BetaScreenshotResult> {
  return { data: await this.display.pngBase64(), mediaType: "image/png" };
}
```

`this.display` is your own desktop wrapper. Arrow-function fields are the wrong form for tools; write methods.